A tunnel's CA certificates, short for certificate authority certificates, anchor trust in the TLS session of a Claude Enterprise MCP tunnel. Anthropic checks your proxy's server certificate against them, counting only the ones that haven't been revoked and haven't expired. If the tunnel has no CA certificate, Anthropic doesn't connect to it. You keep the private key of the CA and the private key of the server certificate. Either key, combined with a connect token, would let an attacker impersonate your proxy.